**Am I right that the zoom-apps-sdk skill in the Zoom plugin for Claude keeps working code separate from its API reference material? How is it laid out?**

That's right. The documentation structure shown in the partner-built Zoom plugin's zoom-apps-sdk skill has four folders:

- `concepts/` holds core architectural patterns: architecture, running contexts and security.
- `examples/` holds complete working code: quick start, In-Client OAuth, Layers immersive mode, Layers camera mode, collaborate mode, guest mode, breakout rooms and app communication.
- `troubleshooting/` holds problem-solving guides: common issues, debugging and migration.
- `references/` holds reference documentation: APIs, events, the Layers API, OAuth and Zoom Mail.

Some topics appear in two folders. For the Layers API, for instance, the working code is in `examples/layers-immersive.md` and `examples/layers-camera.md`, while the detailed reference is `references/layers-api.md`.